**Shared request template breaks on one model**

*We route traffic across several Claude models with a single template that sets `thinking.type` to `enabled` and a budget. One route returns a 400 while the rest succeed. Is our budget value off?*

Look at the message. If it reads like this, the budget value isn't the problem:

```text
"thinking.type.enabled" is not supported for this model. Use "thinking.type.adaptive" and "output_config.effort" to control thinking behavior.
```

This `invalid_request_error` means the model on that route has no extended thinking, so no `budget_tokens` value will be accepted as a fix. Migrate those requests from `budget_tokens` to adaptive thinking and effort: set `thinking.type` to `adaptive` and control thinking behavior with `output_config.effort`. Extended thinking is deprecated and exists for earlier models where adaptive thinking isn't available.